A freelance C++ developer has written separate helper functions for captions in a client's Windows meeting app, and now wonders which ones to call when the app joins a Zoom meeting and which ones belong to the person running it.

The Zoom plugin in anthropics/knowledge-work-plugins answers this in its Windows Meeting SDK captions guide with a complete integration example. One handler, `onInMeeting`, sets up the caption controller, checks which transcription features are available, and starts live transcription with translation. A second handler, `onIsHost`, is for the host: it turns on manual captions and gives the host the right to type them. A user ID of 0 means the current user, so the host assigns the privilege to itself.

```cpp
void onInMeeting(IMeetingService* meetingService) {
    initializeCaptions(meetingService);
    checkTranscriptionFeatures();
    startLiveTranscription();
}

void onIsHost() {
    enableManualCaptions();
    assignCaptionPrivilege(0, true);  // Assign to self
}
```